Dozens of different skills can rely on one Model Context Protocol (MCP) server, and one skill can coordinate several MCP servers, according to Anthropic's article "Extending Claude's capabilities with skills and MCP servers" (December 2025). A newly added connection can be taken up by skills that already exist, and a refinement to a skill carries across every connected tool. Anthropic traces this to the separation between MCP, which handles connectivity for Claude, and skills, which handle expertise, and says that separation keeps the architecture composable.